**Q: We use Microsoft.Extensions.AI with the Anthropic C# SDK, and I'd love to get prompt caching going. What caching support has the SDK added, and when?**

Three releases of the Anthropic C# SDK are relevant. Version 12.8.0 (2026-02-19) added top-level cache control, also called automatic caching. Version 12.17.0 (2026-04-23) is the one for your setup: it added prompt caching support through a `WithCacheControl` extension to Microsoft.Extensions.AI. Version 12.21.0 (2026-05-13) added support for cache diagnostics, which was a beta at that release.

To use `WithCacheControl` from your Microsoft.Extensions.AI code, you need 12.17.0 or later. If you also want the cache diagnostics beta, go to 12.21.0 or later, which came after all three additions.